Grace, a fact-checker at a finance newsletter, was handed a draft citing a large token transfer that a writer had found with Claude. She could not approve a rounded figure or a shortened address; she needed values she could look up herself.

The writer had used the Etherscan connector for Claude, and its listing addresses this need. It says: "Results preserve exact addresses, hashes, amounts, and timestamps so you can verify them on Etherscan." A hash is the identifier of a transaction, and an address identifies a wallet or contract. The stated purpose of keeping these values exact is verification. Grace can ask the writer for the hash, address, amount and timestamp that the connector returned, look them up on Etherscan, the block explorer, and compare them with what the draft says.